Operations staff, marketers and administrative workers at startups and small businesses make up one group of non-technical users who need automation tools, and freelancers and solopreneurs make up another. Both groups are the audience of the AI workflow automation platform that Agemo built with Claude, which lets them create automations by chatting and is named CodeWords.